Simply viewing a customer-managed encryption key (CMEK) on claude.ai is enough to make Anthropic examine that key. Verifying it has the same effect, and so does attaching it to a workspace. On Claude Platform and Claude Enterprise, those three events are the triggers for the CMEK key check, which leaves expected access-denied errors in CloudTrail.